A data team's lead needs a stored login that Claude uses from Slack to cover one more address on the reporting service. She plans to send only the changed setting.

Update Bundle Credential, in the Claude Tag endpoints of the beta Organization API, changes a credential held by a Bundle, the package attached to Slack channels or workspaces:

```
POST /v1/organizations/claude_tag/bundles/{bundle_id}/credentials/{credential_id}
```

The credential keeps its identifier, and fields left out are unchanged. Her edit, however, lets the credential match requests it did not match before, so she must include the secret. The same requirement holds for any update that changes a setting in `auth`. If any field is refused, no field is stored, so a rejected request leaves everything as it was. A credential whose `read_only` is true is changed in claude.ai instead.